**Before using an AI study tool on graded law school work**

Because AI rules differ from course to course and professor to professor, and many schools ban or limit AI on graded work, a student should read the honor code and the syllabus AI policy first. This applies to papers, journal notes, graded writing assignments and take-home exams. A student who is unsure should put the question to the professor in writing. Prohibited use counts as an honor code violation, the student bears the consequences, and the tool's guardrails should not be circumvented. These warnings come from the README of the Law Student Plugin in Anthropic's claude-for-legal repository.